`granted_at` is a date-time field on each plugin share returned by List Plugin Shares (`GET /v1/organizations/plugins/{plugin_id}/shares`), an endpoint of the Claude API's Plugins API for Claude Enterprise organizations. It states when the share was given, in a form such as `2026-03-14T09:26:53.589793Z`. If the share's role is later changed in claude.ai, the share is re-granted, and `granted_at` then holds the time of that change instead of the original grant time.